# Decision guide: no answer from the token endpoint

In Linked billing, a beta feature of Claude Platform OAuth, your back end trades an authorization code at `https://auth.claude.com/v1/oauth/token` for a `connection_id` and OAuth tokens. When that call times out, three questions settle the next move.

## 1. What does a second attempt return?

Send the same code again. A code is good for one use, yet the repeat is safe in either case:

| First attempt | Retry result |
| --- | --- |
| Never reached `auth.claude.com` | Succeeds, provided it falls inside the code's 5 minutes |
| Got through | `invalid_grant`, with nothing changed |

On success, store the values and stop here.

## 2. Does a connection exist?

After `invalid_grant`, find out whether the customer is linked. The Claude Console shows this in two places. Your User profiles page labels a connected profile **Linked**, a status visible only to members with the Admin role. Your app's **Overview** tab lists connected customers under **Linked customers**, along with a connection ID that in a normal run matches the one you stored.

If the customer isn't linked, begin again at the pushed authorization request. If they are, the lost response took the connection ID and OAuth tokens with it, so continue.

## 3. Which scopes did you request?

- **`billing:attribution` alone:** Send the customer to approve once more with that same scope. The exchange hands back the existing connection ID and a fresh access token.
- **`billing:attribution` plus `offline_access`:** Approving the same pair again returns `invalid_grant` and leaves the connection untouched. Follow the procedure for linking a customer again: unlink them, then have them link anew.